Anthropic's Commercial Terms of Service (https://www.anthropic.com/legal/commercial-terms) govern use of the Claude Agent SDK for Python. They also apply when you use the SDK to power products and services that you make available to your own customers and end users. The exception is a specific component or dependency covered by a different license, as indicated in that component's LICENSE file.